The `events` argument of `client.beta.sessions.events.send` is a list, passed after the session ID, in the Anthropic Python SDK for Claude Managed Agents (beta). A user turn in that list is an object with two fields: `"type"` set to `"user.message"`, and `content`, an array of blocks. A text block has the form `{"type": "text", "text": "..."}`. The call is made once the session's event stream is open.

```python
client.beta.sessions.events.send(
    session.id,
    events=[
        {
            "type": "user.message",
            "content": [
                {"type": "text", "text": "Save the squares of 1 to 10 in squares.txt"},
            ],
        },
    ],
)
```